**Troubleshooting: a `session.error` appeared during a Managed Agents workflow run**

*Applies to Claude Managed Agents (beta), when an agent runs a workflow: a program that it writes to run many agents in the background.*

**Symptom.** An MCP server went down in the middle of a run, a `session.error` showed up, and you can't tell whether the run is still alive.

**What happened.** When something that the session depends on fails, such as the model, an MCP server, credentials, or billing, the `session.error` goes to the stream of the thread that failed. The event alone doesn't end a run. The run ends only if the failure makes one of its threads fail and the workflow lets that end the run. In that case the error type is `program_error`.

**Where to look.** Each agent in the run has its own session thread, created by the server when the workflow needs it. The primary stream shows those threads' `session.thread_created`, `session.thread_status_running`, `session.thread_status_idle`, and `session.thread_status_terminated` events, but a thread's message events stay on its own stream. You can list, read, and stream run threads like any child thread, so open the failing one for the detail.

**Confirm the outcome.** Keep tracking the run until `workflow_run.status_ended`, then read `result`. An error result nests a type and a message, as this timeout does:

```json
{"type": "error", "error": {"type": "timeout_error", "message": "..."}}
```

The `message` is safe to log. If you don't recognize `error.type`, still handle the result as an error. If you don't recognize `result.type`, handle it as a run that ended some other way.

**If you want to halt the remaining work.** Ask the agent to stop the run, which is how a run's threads are stopped.